**Q: Claude Code failed to authenticate and printed `The refresh token in CLAUDE_CODE_OAUTH_REFRESH_TOKEN was used for this attempt`. Can I retry with the same value?**

Plan on replacing it. The recovery has two steps, in this order. First, scroll up to the refusal that Claude Code printed above that message and fix whatever it describes. Second, set the `CLAUDE_CODE_OAUTH_REFRESH_TOKEN` environment variable, which holds the refresh token that the attempt used, to a new token. Both steps are part of the fix: the refusal gets resolved first, and the new token goes in afterward.